**Archive versus delete: where run endings are recorded**

An archive of a Claude Managed Agents (beta) session, when it succeeds with workflow runs open, ends each run with `{"type": "stopped"}`. A workflow run is one execution of an agent-written multi-agent program. The run's `workflow_run.status_ended`, and the `workflow_run.phase_ended` of any phase still open, don't arrive on the stream, so list the session's events to read them. A successful delete leaves less: no `workflow_run` event reports the end of the session's runs. Either request might instead return 400 while a run is open.